A retailer runs two connections from Claude to its internal tools: one in Kubernetes for the warehouse system and one on plain servers for the returns desk. The same person set up both from an outdated note, and the developer cleaning up wants to know which lines to change.

For MCP tunnels in Claude Enterprise, the location depends on the install method. With Helm, the tunnel domain is `tunnel.domain` and the tunnel ID is `tunnel.id`, both in the values. With Docker Compose, they are `TUNNEL_DOMAIN` and `TUNNEL_ID`, edited in the `.env` file of the first host.

An Owner reads the right values on each correct tunnel's page in claude.ai, and the developer edits each value that is wrong. She saves the edits and holds off on deploying. The next stage decides whether the install needs credentials for the correct tunnel, and deployment follows that.